**Users will ask my app about things that happened in September 2026. Which Claude models' built-in knowledge reaches that far?**

Look at the reliable knowledge cutoff, the date through which a model's knowledge is most extensive and reliable. Claude Opus 5.6 and Claude Sonnet 5.6 both have a cutoff of October 2026, so September 2026 falls inside their range.

Claude Fable 5.2 stops earlier. Its reliable knowledge cutoff is June 2026, and its training data cutoff is also June 2026, even though the model was released on November 9, 2026. Claude Haiku 5.5 likewise has a reliable knowledge cutoff of June 2026. For those two models, September 2026 lies past the cutoff.